A `products[]` filter on Claude Platform's Usage and Cost Analytics API keeps only the rows attributed to the products it lists. Rows that have no product are left out, and so is traffic attributed to a different product. For that reason, check the filtered total against an unfiltered read.

```
GET /v1/organizations/analytics/usage
  products[]=messages_api

GET /v1/organizations/analytics/usage
```